An overnight job with no deadline and a live agent session are priced under different rules. The overnight job can be sent as batched work for a discount. The session cannot, because Claude Managed Agents sessions hold state, run interactively and have no batch mode. A cost estimate for Managed Agents should therefore leave out the Batch API discount, which belongs to the Messages API.